Set Connector Request Block and Delete Connector Request Block share one path in the Claude API's beta Organization reference. The `POST` blocks one directory connector for the organization, and it works whether or not any member has asked for that connector. The `DELETE` removes the organization's Connector Request Block, after which members can ask for the connector again.

```
POST   /v1/organizations/connector_request_blocks/{directory_connector_id}
DELETE /v1/organizations/connector_request_blocks/{directory_connector_id}
```